An image-conversion service runs one-shot agent jobs that never keep anything between runs, and its developer would like the worker to skip all saved-notes handling. On Claude Managed Agents (beta) with a self-hosted environment, those saved notes are memory stores, and `EnvironmentWorker` switches their support off through the sync interval option:

- Python: `memory_sync_interval=None`
- TypeScript: `memorySyncIntervalMs: null`
- Go: a negative duration for `MemorySyncInterval`

Such a value disables memory support entirely, so stores are neither downloaded nor synced. That suits this service only while none of its sessions attach a store. If a teammate later attaches one and the session lands on this worker, it runs without the store even though its system prompt still describes the store to the agent. Workers that may receive sessions with stores should keep the 15 s default or use an interval of at least 5 s.